"Not in a project" and "No tag" are the two catch-all rows in the Claude Enterprise Spend by tag report. The first appears when results are grouped by project and holds spend that happened outside any project. The second appears when results are grouped by a tag (a category such as `cost_code`) and holds spend with no value for it. A project is listed only after it has been used in the selected dates. Recent usage can sit under the previous tag or under none, which is usually corrected within a few days.